On a laptop used for earlier experiments, `AWS_BEARER_TOKEN_BEDROCK` is still exported and the AWS identity is a personal IAM user. The developer now wants Terraform to deploy a brewery's order-desk agent to Claude Managed Agents on Amazon Bedrock.

Both leftovers conflict with the Anthropic Terraform provider (`anthropics/anthropic`, in beta). The provider stops while `AWS_BEARER_TOKEN_BEDROCK` is set, so the variable must be unset. Terraform also has to run as an IAM role, not an IAM user. The provider block omits `organization_id` and sets three arguments, here from declared variables:

```hcl
provider "anthropic" {
  platform       = "bedrock"
  aws_region     = var.aws_region
  aws_account_id = var.aws_account_id
}
```

The rest of the configuration uses only the provider's Amazon Bedrock types.